A developer reading through an old agent demo wants to know what the coding agent was told to build before anything else, ahead of any screens or servers. The answer is in `prompts/canopy/BUILD_PLAN.md` in Anthropic's archived `riv2025-long-horizon-coding-agent-demo` repository, which was built for the AWS re:Invent 2025 demo and is no longer maintained. That plan specifies Canopy, a JIRA-like project management app. It tells the agent to write exact Zod schemas (TypeScript validation definitions) in `shared/src/schemas/` as its first coding step, called Phase 1.

Seven schema files are defined: `common.ts`, `project.ts`, `issue.ts`, `sprint.ts`, `board.ts`, `comment.ts` and `search.ts`. The plan treats the `shared/` package as the single source of truth for request and response types. Both frontend and backend import from it, which the plan says makes contract mismatch impossible at compile time.